A practice manager at an orthopedic clinic worries that a receptionist might privately message the Slack assistant and paste in a patient's details, out of everyone's sight. She has been relying on reminders at staff meetings.

Claude Tag, the Claude app that works in Slack channels, isn't covered by Anthropic's Business Associate Agreement, so protected health information must not reach it through a direct message either. The setting that closes this path is the **Allow direct messages** toggle. At `claude.ai/admin-settings/claude-tag`, select **Edit** on the **Direct messages** row and turn off **Allow direct messages**. Claude is then reachable only in channels.

Only an Owner of the Claude organization can change this toggle. If the practice manager holds just the **Claude Tag Admin** permission, she has to ask an Owner to do it.